**Q: Does Claude Code tell me anywhere when it ignores my mod? I've been staring at the chat and I can't see any complaint, so I assumed it never reports these things.**

It does report them. Claude Code writes a single line that names your mod in cases such as these: an error in your code that prevents the mod from loading, a hook that was skipped, or another mod refusing yours.

The chat isn't always where that line goes. Its destination depends on the type of session, and it can be the transcript, the debug log, or stderr. Sessions that hot-reload a plugin directory show it in the transcript, other interactive sessions write it to the debug log, and `claude -p` runs with `--plugin-dir` mostly use stderr.